**Letting an agent run tools unattended makes me nervous. Can Claude Managed Agents make it ask me first? Does that cover MCP tools too?**

Yes, through permission policies. These are settings in Claude Managed Agents that control how each tool call from the agent is handled. A call is treated in one of three ways: it is allowed, it waits for your approval, or it is checked by the server.

The policies reach beyond the built-in tools. They apply to the agent's built-in tools, its MCP tools and its custom tools, the ones that you define yourself. So a call to an MCP tool can be made to wait until you approve it.